**Q: My MCP server calls two downstream APIs. Can it forward the access token it got from the client? It also proxies OAuth through one fixed client ID, if that matters.**

Don't forward it. A Model Context Protocol (MCP) server that calls other APIs must get a separate token for each of them, so yours needs one token per downstream API. MCP's security best practices cover this under the name Token Passthrough.

The fixed client ID does matter. An MCP server that proxies OAuth with one static client ID must get the user's consent for each MCP client, so consent given for one client doesn't cover another. That topic is called the Confused Deputy Problem.